**Which sides of an image does Claude pad?**

*Half-remembered detail: the Claude API pads images, but only ones it shrinks, with a border all round. Correct?*

Neither part is right. Claude pads every image, resized or not, and only along the bottom and right edges, up to the next multiple of 28 pixels. An image of 924×1307 becomes 924×1316. Claude perceives the padded version, but the added strip is empty, and your content stays inside the un-padded resized region.

Normalize or rescale with the resized dimensions. Dividing by the padded ones scales every coordinate by a small amount. In Python:

```python
resized_w, resized_h = 924, 1307  # not 924, 1316
x, y = 462, 900                   # point returned by Claude
nx, ny = x / resized_w, y / resized_h
```